# Team memo: who gets write access to our agents' memory stores

**To:** engineers building the travel-planning agents on Claude Managed Agents
**About:** memory stores (beta), which persist agent knowledge across sessions

A memory store holds up to 10,000 memories. At that point, writes to new memories fail. That includes our direct calls to `POST /v1/memory_stores/{memory_store_id}/memories`, the CLI equivalent `ant beta:memory-stores:memories create`, and the agent's file writes to unmapped paths. Memories already in the store can still be read and edited. The rules below apply the four recommended practices for staying well under the limit and recovering gracefully if we hit it.

1. **Keep stores small and focused.** The limit is counted per store, so we won't pour everything into one general-purpose store. Each traveler gets a store of their own, destination knowledge shared by all agents gets one, and project-specific context, such as a group retreat we're organizing, gets another.

2. **Condense or prune early.** Stale and redundant memories should be cleared before a store fills up.

3. **Add a fresh store when one outgrows its useful scope.** Attach the new store for new content and attach the old one with `read_only` access. The agent keeps reading from both, and its writes land only in the new store.

4. **Grant `read_write` only to sessions that add memories.** A session that just looks things up in the shared destination store gets `read_only`. With fewer writers, it's easier to track where growth comes from.

Rules 3 and 4 are the two situations where `read_only` belongs: an outgrown store kept beside its successor, and reference material that a session consults without changing.

One platform caveat affects planning: on Claude Platform on AWS, sessions on self-hosted environments can't attach memory stores.